Yusuf supports a field-inspection company whose Model Context Protocol (MCP) server returns written reports without trouble. Now inspectors want site photos served too, and putting image bytes into the same field as the report text has not worked.

Resource contents in MCP specification 2026-07-28 come in two forms, text or binary, and each has its own field. Text content goes in `text`:

```json
{
  "uri": "file:///example.txt",
  "mimeType": "text/plain",
  "text": "Resource content"
}
```

Binary content goes in `blob`, which holds base64-encoded data:

```json
{
  "uri": "file:///example.png",
  "mimeType": "image/png",
  "blob": "base64-encoded-data"
}
```

The reports stay as they are. For each photo, Yusuf's server base64-encodes the image and returns it in `blob`, with a MIME type such as `image/png` for a PNG file.